Session customization in a Claude Code self-hosted environment covers five areas: wrapper scripts, lifecycle hooks, on-demand runners, MCP servers, and permissions. A session is one Claude Code task that a developer started, and a runner is the program inside the organization's network that executes it. Wrapper scripts serve to supply per-session credentials. Self-hosted environments run cloud sessions on infrastructure the organization operates, and they are in public beta on Team and Enterprise plans, off by default.